**Troubleshooting: Claude's answers about my research are generic, or the conversation goes in circles**

*Generic answers.* The Claude Academy course AI Fluency for Scientists (beta) observes that AIs tend to answer generically unless they have context about your work, such as your research, your methods and your goals. Supplying that context is the fix, and the course also teaches how to make it persist between sessions.

*The wrong kind of help.* Check whether you stated both goals: what you are trying to achieve, and what you want the AI to do. The course's lesson on setting a clear goal teaches that the framing of a goal shapes the AI's approach, so naming both goals clearly makes it more likely that you get the help you were looking for.

*Going around in circles.* When the work with AI feels circular, the course advises pausing to reflect on your goals and confirming that they are the right ones.

*Worry that earlier work is lost.* Claude reads the whole chat each time, so one ongoing conversation keeps track of what came before. There is a limit: once a chat gets very long, Claude works from a summary of its earlier parts.

*Unable to find the chat again.* On claude.ai you can rename a conversation and pin it in the Claude sidebar, which suits a chat you will come back to over a long period.